**An end customer closed their account. How do I get rid of their user profile in the Claude API?**

Call `DELETE /v1/user_profiles/{id}` with the profile's `uprof_` ID. A user profile is the record you create on Claude Platform for each end customer, and the delete removes it along with the details you supplied, including `name`, `external_user_details`, and `metadata`.

Two situations call for it: an end customer closes their account, or an end customer asks you to erase their data. Check the ID carefully before you send the request, because a delete can't be undone.